**Will `/claude-api user-profiles` pick an organization and connect my cloud project to it? I'm nervous about it choosing the wrong one.**

It won't touch that. The `/claude-api user-profiles` subcommand in Claude Code adds user profiles to your code, writing each user profile ID into the spot that your cloud platform requires. Linking accounts, projects or organizations is left to you.

Your caution belongs with that manual step. Once a cloud account or project is linked to the Anthropic organization that holds your user profiles, you can't unlink it yourself. Decide which organization should hold the profiles first, and link only after that.